At a small software firm, the operations manager keeps hearing the same complaint: employees spot problems in the product, file a note and wait. She wonders whether any company has gotten ordinary staff to resolve such problems themselves.

Anthropic's case study on Gumroad, an e-commerce platform for digital creators, describes one such company. It says Gumroad uses Claude to empower every team member to have a meaningful impact on its product. The case study names three outcomes: improved customer support, faster feature shipping, and the creation of a "just fix it" culture across the company. The clearest example is Gumroad's customer support team, which uses Claude to triage issues and often fix them instead of passing each one to engineers.